The Recording & Transcription guide of the partner-built Zoom plugin for Claude offers two options for archiving Zoom cloud recordings before they expire. Option 1 downloads immediately when the `recording.completed` webhook event arrives, handing the event payload to `archiveRecording`:

```javascript
app.post('/webhook', async (req, res) => {
  if (req.body.event === 'recording.completed') {
    await archiveRecording(req.body.payload);
  }
});
```

Option 2 is a batch download carried out by a scheduled job, implemented in the guide as the function `downloadPendingRecordings`.